The Quora Ads Optimizer - Automations.app plugin in the Claude marketplace includes six skills. They are `quora-ads-account-review`, `quora-ads-bidding-pacing`, `quora-ads-campaign-plan`, `quora-ads-contextual-targeting`, `quora-ads-conversion-measurement` and `quora-ads-creative-brief`. Each name begins with the prefix `quora-ads-` and ends with the part of Quora Ads work that the skill handles, from reviewing an account to briefing creative.